# A pairing session on caller versions

Two developers are reviewing a Claude API integration with `claude-opus-5-6`. It uses programmatic tool calling, where Claude calls tools from Python inside a code execution container.

**Noor:** Our request now declares the `code_execution_20260521` version of the code execution tool, but this definition names the older one. Does it need updating?

```json
{
  "name": "lookup_order",
  "description": "Look up an order. Returns a JSON object with status and total.",
  "input_schema": {
    "type": "object",
    "properties": { "order_id": { "type": "string" } },
    "required": ["order_id"]
  },
  "allowed_callers": ["code_execution_20260120"]
}
```

**Teo:** No. `allowed_callers` accepts `"code_execution_20260120"` and `"code_execution_20260521"` as interchangeable values. Whichever tool version the request uses satisfies a tool listing either one. The feature itself needs `code_execution_20260120` or later, and we meet that.

**Noor:** Our `send_summary` tool has no such field at all.

**Teo:** Leaving it out means `["direct"]`. Claude is guided to call that tool itself, the traditional way. If we wanted scripts to use it, we would add the field at the same level as `name`, `description` and `input_schema`.

**Noor:** What does the API do with the list?

**Teo:** It uses the list to decide how the tool is presented to Claude, and the list gets validated against `tool_choice`. So we should look at both settings together when we edit either.

**Noor:** And it refuses a direct call to `lookup_order`?

**Teo:** It doesn't. `claude-opus-5-6` is strongly guided to follow the list, but nothing at the API level blocks a direct call. Our handler has to cope with a direct `tool_use` for that tool as well.